**Which Claude models can I use with structured outputs? Need exact IDs.**

Structured outputs, a stable feature for getting JSON that follows your schema, are supported on these 20 models:

- **Fable:** `claude-fable-5-2`, `claude-fable-5-1`, `claude-fable-5`
- **Mythos:** `claude-mythos-5-2`, `claude-mythos-5-1`, `claude-mythos-5`, `claude-mythos-preview`
- **Opus:** `claude-opus-5-6`, `claude-opus-5-5`, `claude-opus-5`, `claude-opus-4-8`, `claude-opus-4-7`, `claude-opus-4-6`, `claude-opus-4-5-20251101`
- **Sonnet:** `claude-sonnet-5-6`, `claude-sonnet-5-5`, `claude-sonnet-5`, `claude-sonnet-4-6`
- **Haiku:** `claude-haiku-5-5`, `claude-haiku-4-5-20251001`

Two of these IDs end in a date, `claude-opus-4-5-20251101` and `claude-haiku-4-5-20251001`, while the others have no date suffix. Support spans all five families, so you can pick a Haiku or Sonnet model as well as an Opus, Fable or Mythos one.